`"us"` is the effective value governing data at rest and endpoint processing for Claude Managed Agents sessions that run on Claude Platform on AWS. It is not something a developer selects, because the setting behind it cannot be configured on that platform, for Managed Agents or for Messages API use. The setting is workspace geo, one of two independent data residency controls. The other, inference geo, concerns where model inference runs.